The **ID** column on the Claude Console's Workspaces page, at `platform.claude.com/settings/workspaces`, shows the value to put in a Claude API request's `anthropic-workspace-id` header. That page lists the default workspace along with the others. The Admin API offers the same IDs through List Workspaces, with one difference: the default workspace is left out of its results unless you pass `include_default=true`.